The `build-zoom-rest-api-app` skill, part of the partner-built Zoom plugin for Claude in Anthropic's knowledge-work-plugins repository, describes itself as background reference for deterministic server-side Zoom automation and resource management. It is not meant as the first stop. Its own guidance is to prefer `plan-zoom-product`, `plan-zoom-integration` or `debug-zoom` first, and to route to `build-zoom-rest-api-app` afterward when endpoint-level detail is required.